**Daily updates of user-added marketplaces outside Code**

New hooks and programs can arrive on a device with no prompt when a user has added a plugin marketplace outside **Code**. In Claude Desktop on third-party (3P) from version 20.12914.0, the app refreshes such a marketplace's plugins following every launch and roughly daily after that. The control for this behavior is the marketplace's **Sync automatically** switch. Marketplaces that predate the update have it off, whereas the window for adding a marketplace shows it on by default.